# Voltn Connector Tools, Compared by Purpose

The Claude marketplace listing for the Voltn connector names its tools alphabetically. Voltn is a file sharing and collaboration platform, and a tool is a named operation that the connector makes available to Claude. The table sorts the listed names into three groups according to the kind of work each name points to.

| Finding, browsing and reading | Organizing and tracking activity | Shares and deposit links |
|---|---|---|
| `search` | `create_folder` | `list_shares` |
| `browse_folder` | `create_upload_link` | `revoke_share` |
| `list_roots` | `copy` | `create_deposit_link` |
| `recent_files` | `move` | `list_deposit_links` |
| `resolve_path` | `rename` | `revoke_deposit_link` |
| `get_path` | `file_activity` | `request_files_by_email` |
| `file_info` | `folder_activity` | |
| `read_file` | `list_versions` | |
| `download_file` | | |
| `get_download_url` | | |

The first group is the largest, with ten names. It includes two path tools, `resolve_path` and `get_path`, and two download tools, `download_file` and `get_download_url`.

Eight names make up the second group. Three are single verbs for rearranging content: `copy`, `move` and `rename`. Activity comes as a pair, with `file_activity` for one kind of object and `folder_activity` for the other, and `list_versions` completes the tracking side.

The third group has six names. A deposit link is the connector's means of requesting files from third parties, and it has tools named for creating, listing and revoking. Shares appear in `list_shares` and `revoke_share`, while `request_files_by_email` is the sixth member.